**Why a cached proxy or certificate value waits for server confirmation in Claude Code**

A proxy or certificate authority read from a local cache could redirect or intercept the very request that confirms an organization's settings. Claude Code guards against this in server-managed settings, the Teams and Enterprise configuration fetched from Anthropic's servers: proxy and TLS entries in the cached `env` block stay inactive until the session's fetch confirms the payload. Examples of the held variables are `HTTPS_PROXY`, `NODE_EXTRA_CA_CERTS`, and the mTLS pair `CLAUDE_CODE_CLIENT_CERT` and `CLAUDE_CODE_CLIENT_KEY`. Only the server-fetched cache is treated this way.